**Recommended rollout of the unified Claude experience**

The unified Claude experience, which merges Chat and Cowork for Claude Enterprise, has a recommended three-step rollout:

1. **Review.** Involve IT, security, and procurement. The review covers two components: Claude chat and Cowork in the cloud.
2. **Pilot.** Use a sandbox organization or a single role, after checking the egress, connector, sharing, and Computer access settings.
3. **Expand.** Add members in waves after two to four weeks of monitoring usage and feedback.